A fact-checker at an investment newsletter accepts that the figures in a preview are cited but asks about sentences with no number, such as a remark on tariffs. The earnings-preview-single skill, in the S&P Global plugin, treats both alike. Every factual claim, numeric or qualitative, must be an `<a class="data-ref">` tag that links to its appendix entry. A number looks like this:

```html
<a href="#ref-1" class="data-ref">$152.3B</a>
```

A qualitative statement has the phrase itself wrapped:

```html
<a href="#ref-25" class="data-ref">management flagged tariff headwinds as the primary margin risk</a>
```

The aim is that no fact appears without a traceable source in the appendix. The fact-checker clicks the tariff phrase and lands on row `ref-25`, where its origin is recorded.